**Which tools come with the LunarCrush plugin?**

The LunarCrush plugin, which adds real-time social media data to searches, lists eleven tools on its page in the Claude marketplace. In the order shown, they are `List`, `Cryptocurrencies`, `Stocks`, `Topic`, `Creator`, `Post`, `Topic_Time_Series`, `Topic_Posts`, `Search`, `Fetch`, and `Authentication`.

Three of the names begin with "Topic": `Topic`, `Topic_Time_Series`, and `Topic_Posts`. The last two of those are the only tool names written with underscores, and the other nine are single words.